**`audio` blocks in Claude Agent SDK tool results**

An `audio` block is one of the block types accepted in the `content` array that a custom tool handler returns, and its treatment depends on the SDK language. The TypeScript Claude Agent SDK saves the audio to disk, and Claude receives a text block holding the saved file path. The Python Claude Agent SDK drops the block from the tool result and logs a warning.